**Visible controls in MCP Apps**

Visible controls, such as segmented buttons, toggle chips, and inline tabs, are the preferred way to offer choices in an MCP App, an interactive interface that appears within Claude's conversational flow. These controls keep their options on display, and developers should choose them over menus and dropdowns. Two problems count against menus: they conflict with the host container, and they are harder to use on mobile.